**Doing other work while a reconciliation runs**

There is no need to sit and watch while Claude matches transactions. A second task can begin in a new session, opened from the sidebar, as the first one continues. To know when to come back, the user watches that same sidebar: Claude Cowork displays a grey dot there once the reconciliation requires the user's attention.